A source build of the `ant` CLI, Anthropic's Claude API tool for the terminal, uses `go install` and requires Go 1.26.11 or later:

```bash
go install github.com/anthropics/anthropic-cli/v2/cmd/ant@latest
```

The binary lands in `$(go env GOPATH)/bin`, so that directory has to be on `PATH`. If it is not listed there yet, add it:

```bash
export PATH="$PATH:$(go env GOPATH)/bin"
```